Claude Opus 5.6 might ignore text such as a decision or a handoff note in a mid-conversation system message (a `role: "system"` entry in the Claude Messages API `messages` array) when no line introduces it. The opening depends on the origin. For text from the application, begin with "This app received the following while you were working." For the user's words, begin with "The user sent the following message while you were working."